After cloning anthropics/commerce-agents, a contractor building a store assistant for a furniture seller looks through the folders for a ready-made test runner and finds none. He wonders whether his checkout is incomplete.

Nothing is missing. The repo ships no eval harness, and the `commerce-evals` skill in its commerce-builder plugin gives the reason: a case only means something against the builder's own catalog, orders, and fixtures. The suite is his to write.

The skill also splits the testing work in two. Gate behavior that needs no model, namely provenance, caps, guardrails, and approval, is unit-tested with `FakeClient` in `commerce_common/testing.py` (in the reference repo, `commerce_common/` is `commerce-common/commerce_common/`). Evals are reserved for what the model decides. His check on a cap is therefore a unit test, while his check on which sofa the agent picks is an eval.